**Does a Claude API file deletion return 204 with no body?**

*Q: My test asserts a 204 and an empty body after I delete a file with the Claude API, since that's what I expect from a DELETE. The test fails, though nothing looks like an error. What am I missing?*

A: The assertion expects the wrong response. A successful call to the Claude API's Delete File endpoint, `DELETE /v1/files/{file_id}`, returns HTTP 200 with a JSON body like this one:

```json
{
  "id": "file_011CNha8iCJcU1wXNR6q4V8w",
  "type": "file_deleted"
}
```

Change the test to expect status 200 and to parse the body. The `id` field holds the ID of the deleted file. The `type` field is optional, and for file deletion its value is always `"file_deleted"`.